A teammate pastes terminal output into chat and asks Elif, who maintains a ferry-timetable assistant, whether it proves that the setup works. It came from `ant auth status`, the status command of the `ant` CLI for Claude Platform. An excerpt:

```text
Credentials
  (active) * Profile (user_oauth) [via active_config]       sk-ant-oat01-EXA...
...

Workspace
  (active) * Workspace                                      wrkspc_01... (Engineering)
```

Elif reads the `(active) *` rows. Under `Credentials`, the winner is the row `Profile (user_oauth) [via active_config]`, with a token that starts with `sk-ant-oat01-`. Under `Workspace`, the winner is the workspace named Engineering.

That tells her what the CLI selected. It doesn't prove that a request will succeed, because the command reports status without performing a health check. For the same reason, she turns down the teammate's idea of gating a script on the command's exit status.